Claude Code Review, the Claude Code feature that reviews pull requests, has no flat per-review price. An organization's spend comes from two quantities: what each review costs and how many reviews run. The cost of a single review scales with four things: the review level, the size of the change, the complexity of the surrounding code, and how many candidate issues need verification. The number of reviews is set by how often reviews run in each repository.